SEP-2596, the Model Context Protocol (MCP) feature lifecycle policy created 2026-04-17, assigns two roles at the start of a lifecycle change. Proposing is open to any contributor, who may put forward the deprecation of a feature, an extension of its deprecation timeline, or its restoration to Active, always through the SEP process. Sponsoring the proposal is limited to a Maintainer or a Core Maintainer.